The Zoom Phone lifecycle workflow in the Zoom plugin's phone skill divides an integration into seven numbered stages: Provision, Authorize, Initialize UI, Engage, Persist, Post-call and Operate. It begins with the account having Zoom Phone and ends with tracking deprecations and updating endpoint and event mappings. The Zoom plugin is a partner-built Claude plugin in Anthropic's knowledge-work-plugins GitHub repository that helps plan, build and debug Zoom integrations.